Where do the drafts go? A nonprofit's grant writers have Claude produce Markdown proposals inside claude.ai chats, and the developer of their internal library finds none of them among the attachments or tool-made files.

Such drafts are artifacts: versioned documents, for example code or Markdown, that the assistant generated or updated in a response. The Compliance API's Get chat messages endpoint lists them in a message's `artifacts` array, typically on assistant messages:

```json
"artifacts": [
  {
    "id": "claude_artifact_01HqRsTuVwXyZa2BcDeFgH4J",
    "version_id": "claude_artifact_version_01KmNpQrSt3UvWxYz5AbCdEfG",
    "title": "Dashboard Requirements Draft",
    "artifact_type": "text/markdown"
  }
]
```

`title` and `artifact_type` suit a library index, and `version_id` is the value used to download the content. The array can be `null`. It also leaves out code artifacts (ID prefix `cart_`), and a report from Claude's Research feature can be missing from it.

The endpoint serves Claude Enterprise organizations through a Compliance Access Key with `read:compliance_user_data`.